**Code review: a verifier subagent for Claude Code**

A teammate asked for feedback on a subagent, which is a scoped helper that runs inside one Claude Code session. The draft sat uncommitted on their machine:

```markdown
---
name: verifier
tools: Bash, Read
---
Start the app and fix whatever is broken.
```

**Add a description.** Subagents are Markdown files in `.claude/agents/`, and each has a name, a description of when to use it, and the tools it may touch. The middle item is absent here.

**Make it report.** A verifier runs the app and checks behavior. The revised `.claude/agents/verifier.md` below says how to start the app, what to exercise and what to compare against, and it rules out fixes:

```markdown
---
name: verifier
description: Runs the app and checks the change works before the session reports done
tools: Bash, Read
---
Start the app with make run. Exercise the changed behavior and the two
nearest neighboring flows. Report what you ran, what you saw, and any
behavior that does not match plan.md. Do not fix anything; report only.
```

**Treat other repeated jobs the same way.** Stripping needless complexity after the main agent finishes suits a code simplifier. Exploring the codebase and reporting back without flooding the main context suits a researcher.

**Commit the file.** Definitions checked into Git are shared by the whole team. Controls belong in the repository too: more parallel sessions produce more output, so governance has to come from configuration there. Hooks and permission settings in the repo cover all sessions, and a session's actions are logged and attributed to the engineer who ran it.